**"Just for this reply" instructions**

Some instructions matter for exactly one response, for example asking for a very short answer while someone is on call. Sending one as an ordinary system message and deleting it next turn invalidates the Claude prompt cache from that point, and on models with preserved thinking it invalidates later thinking blocks and can cause a 400 error. Decide the scope up front instead: send it already marked to expire and never remove it from `messages`. The marking is `clear_at: "next_user_message"`, which makes it a turn-scoped system message, in beta with the header `mid-conversation-system-clear-at-2026-08-21`.